**How far the Compliance API reaches once the EFS terms are accepted**

Enterprise Frontier Safeguards (EFS) is a beta offering that an organization on Claude Platform on AWS turns on for individual workspaces. Accepting its terms has effects beyond those workspaces, and the Compliance API is the clearest case: it turns on at acceptance and begins recording activity.

Two kinds of relationship between organizations need to be kept apart, because only one of them extends the Compliance API.

The first is the link to a profile in the Verification Portal (portal.anthropic.com). Acceptance turns on the Compliance API for the accepting organization and for every other eligible organization linked to the same profile. Timing doesn't close the set, since an organization linked to the profile after acceptance can get the Compliance API too.

The second is the relationship between a Claude Console organization and its parent organization. The Compliance API doesn't spread along this path. It doesn't pass up to the parent, and it doesn't pass across to the other organizations under that parent.

The change also can't be reversed by the customer. In a Claude Console organization that has EFS, you can't turn the Compliance API off yourself.

A second organization-wide effect concerns stored traffic. After access is granted, any workspace configured to retain data may keep copies of API requests and responses, whether it retains them in Anthropic-managed storage or in your own bucket. Your team can read such a copy in only two cases: you connect **Safety Case and Transcript storage**, or Anthropic flags the copy for your review. Copies that have already been kept stay in place when you later reconfigure workspace or organization settings.